**Errata for our internal wiki article on Enterprise Frontier Safeguards**

Four sentences in the article about Enterprise Frontier Safeguards (EFS, in beta) on Claude Platform are wrong. Replace them as follows.

*Was:* "We have a week to react when Anthropic sends an alert."
*Now:* The Verification Portal (portal.anthropic.com) can ask us, before we accept the EFS terms, to confirm two deadlines. We respond to Anthropic's alerts within 48 hours, and we report back within 7 days.

*Was:* "An admin can pause the Compliance API, and our parent organization inherits it."
*Now:* The Compliance API turns on and begins recording activity when the terms are accepted. We can't turn it off ourselves in a Claude Console organization that has EFS. It doesn't spread to the parent organization or to the other organizations under that parent. An organization linked to our portal profile after acceptance can get it, though.

*Was:* "Access Transparency is an organization-wide toggle."
*Now:* Access Transparency records Anthropic personnel access to the data it covers, and it turns on one workspace at a time. On Claude Platform, Claude Models on Google Cloud (Anthropic managed) and Claude Platform on AWS, turning on EFS for a workspace or attaching a customer-managed key to it is enough. Once on, it stays on.

*Was:* "Our main organization is mostly internal, so we answer Internal use."
*Now:* An organization that carries both internal and customer traffic answers **Customer use**. The portal can create a separate **Internal use** organization or link an existing one, and our internal traffic moves there. In both cases the portal links the two organizations, and that link can't be undone.